**Q: Max plan, Claude Code v2.1.270, `DISABLE_TELEMETRY` set. Remote Control fails with "Remote Control requires feature-flag evaluation". Why?**

Your version is the cause. From v2.1.154 through v2.1.282, Claude Code shows that message whenever `DISABLE_TELEMETRY` or `DO_NOT_TRACK` is set, and v2.1.270 falls inside that range. Update Claude Code to a version that supports Remote Control with these variables set. On such a version, Pro, Max, Ultra, Team, and Enterprise users can keep either variable and still continue a local session from a phone or browser, provided `CLAUDE_CODE_DISABLE_FEATURE_FLAGS` and `DISABLE_GROWTHBOOK` are unset. An organization that requires Trusted Devices is the exception, and there the variable must be unset.